**Q: I'm new to Managed Agents on Amazon Bedrock. My event stream ended after someone deleted the session. Is that expected? And what are these `session.usage` events I kept seeing before that?**

Yes, that is the intended behavior. In the beta Managed Agents API on Amazon Bedrock, deleting a session emits `session.deleted`. That event terminates any active event stream, and the session emits nothing after it. Its `processed_at` field records when the deletion happened.

The `session.usage` events are periodic snapshots of the session's usage and tracked list cost. The figures are cumulative, so each snapshot is a running total for the session. Adding snapshots together would count the same usage more than once.